**Which Anthropic Admin API calls can't be made with an API key at all?**

*I'm planning our provisioning scripts and want to know up front where a key won't be enough.*

Plan on an `org:admin` OAuth token for these:

- the service account endpoints
- the federation issuer endpoints
- the federation rule endpoints
- requests that create, change or delete a telemetry destination

The service account and federation endpoints are OAuth-only: they reject API keys, including an `sk-ant-admin` Admin API key. Most other Admin API endpoints accept a key.

Put the token in `ANTHROPIC_AUTH_TOKEN`, which the default SDK client and the `ant` CLI read automatically and send as `authorization: Bearer`. Leave `ANTHROPIC_API_KEY` unset in that shell, because the key is used whenever both variables are set.